A botanical garden's operations developer keeps a one-button tool for missing staff phones. Its first action ends the person's Claude sessions, and its second posts a reminder to "look at the company login later."

For Claude Enterprise, that order is backwards. The response to a lost or stolen device begins at the identity provider, the service that handles the organization's logins. Sign the person out there, or disable their account there, before anything else. Otherwise, whoever holds the phone can sign in to Claude again through the identity provider session on that device or through the person's mailbox.

Once that is done, the tool can look the member up by email address, check that the result is the right person, and call the Admin API's sign-out endpoint, `POST /v1/organizations/users/{user_id}/sign_out`, which is in beta.